A fitness app generates short workout reminders, and its settings file merges defaults into every Claude API request. To get reminders with no reasoning step on Claude Haiku 5.5, the developer overrides only the thinking type and sets it to `"disabled"`. The merge leaves an older `budget_tokens` entry beside it, and the API answers with a 400 `invalid_request_error`.

When the type in the `thinking` object is `"disabled"` or `"between_tools"`, three fields are not permitted next to it: `display`, `budget_tokens` and `block_binding`. Any one of them is enough to fail the request. The `"between_tools"` value is the form of thinking off that only Claude Sonnet 5.5 accepts.

The developer should replace the whole object instead of merging into it, keeping effort at `high` or lower:

```json
{
  "model": "claude-haiku-5-5",
  "thinking": {"type": "disabled"}
}
```